**Questions and answers about `profile_stale_allow` in Anthropic Sandbox Runtime**

*Where does this warning come from?*
Anthropic Sandbox Runtime (srt) on Windows (alpha) records a profile grant, which makes listed directories of the user profile readable to sandboxed commands. If a release narrows that list and the grant was made with an older list on the same profile, or if a grant's run was cut short, `initialize()` re-runs the grant as the user, without a prompt, and removes entries that have left the list. The warning marks entries it could not remove, for example because access was denied or a volume was unreachable.

*Does the session still start?*
Yes. A refresh that finishes with leftover entries does not stop the session. `getWindowsProfileReadWarnings()` lists each path as `profile_stale_allow`, and `getWindowsProfileReadRefresh()` returns the run's result.

*Is the path still exposed?*
It may be. A path named in the warning may remain readable to sandboxed commands until its entry is removed, and the warning appears at every start until then.

*Will srt try again by itself?*
The entries stay recorded, and `initialize()` retries on those paths alone. It does so no more than once every six hours, only on local volumes, and never in a way that keeps another starting session out. Each attempt is stopped after about ten seconds, so an entry on a tree too large to walk in that time is not cleared at a session start and keeps its warning.

*How can the entries be retried on demand?*
This command tries all of them at any time:

```
srt-win profile retry-stale
```

*Can the same refresh make more of the profile readable?*
No. A list that widens what is readable is never applied this way; `initialize()` rejects with `profile_grant_outdated` instead.